The 3-statement-model skill in Anthropic's anthropics/financial-services repository defines three EBITDA-based credit metrics. Total Debt / EBITDA is the leverage multiple, calculated as Total Debt / LTM EBITDA, where LTM means last twelve months. Net Debt / EBITDA is (Total Debt - Cash) / LTM EBITDA and shows leverage net of cash. Interest Coverage is EBITDA / Interest Expense and measures the ability to service debt. Claude calculates them only when the user prompts for credit analysis or the template explicitly requires it.